On iOS and Android there is a standalone app, and claude.ai is the other place to use it. Those are the options Anthropic listed on October 21, 2026 for its new app in which Claude acts as a proactive agent. That app, released as a waitlisted research preview for Pro, Max, and Ultra plans, is Claude Duet.